**How do I create a cloud environment in the Claude Desktop Code tab, and how do I get rid of one I no longer use? I expected a delete button.**

Both jobs begin in the environment selector, the control where you choose where Claude runs.

- **Create:** open the **New environment** dialog, and select **Cloud** if it asks where the environment runs.
- **Edit or archive:** hover over one of your own cloud environments and click the gear icon.

The removal option for cloud environments is archiving, while **Delete environment** is for local and SSH ones. If your prompt box is in the middle of the window, saved environments are in the **Environments** submenu of the folder menu under the box.